Any product squad at a pharmacy-delivery company can spin up its own agent, and the platform engineer usually hears about it afterward. She has been hand-picking which ones get a daily safety review, and last week she found two that were never added.

On a self-hosted Claude Managed Agents server, that review is risk detection: Claude checks agents' sessions every day and reports risky behavior. You choose which agents it covers when you set it up. The recommended choice is to turn it on for all agents, because agents created later are then reviewed automatically, and her hand-kept list becomes unnecessary. The reviews are calls to Claude Haiku 5.5 through the inference provider and are billed to the organization. If she sets up another server, she should check the risk detection availability details first, since some servers can't run the feature.